Two days into adding login to her MCP server for a gym booking system, Sofia has sketched a user table, a token generator and an endpoint where client apps sign up. The list of things to build keeps growing.

To protect an MCP server over HTTP, she should use an existing identity provider or authorization server product. In MCP authorization, the authorization server authenticates the user and issues tokens. It can be a separate service or be hosted together with the MCP server. Her MCP server is an OAuth resource server, so it validates access tokens and doesn't issue them.

The sign-up endpoint can go too. Client registration happens between the MCP client and the authorization server, so the MCP server needs no registration code. Sofia deletes the sketch, picks a product, and writes the token validation.